Onboarding a new hire onto OpusClip's revenue team involves a first-day clone that delivers all of the team's workflows at once. Anthropic's case study names three of the commands the newcomer can use right away in Claude Code: `/renewal-analysis`, `/morning-brief`, and `/call-coaching`. What gets cloned is the team's shared GitHub repo of Claude Code skills, the place where each validated workflow is uploaded.